Kofi is a freelance translator who bills a dozen clients each month. Some pay late, and one was billed by mistake last week. He wants to know whether an AI assistant connected to his payments account has tools for the whole billing cycle or only for drafting a bill.

The PayPal MCP server in the Claude marketplace, which lets AI agents interact with the PayPal platform, lists seven invoice tools:

- `create_invoice`
- `list_invoices`
- `get_invoice`
- `send_invoice`
- `send_invoice_reminder`
- `cancel_sent_invoice`
- `generate_invoice_qr_code`

Going by the names, these reach beyond drafting. `create_invoice` and `send_invoice` match making and sending a bill, while `list_invoices` and `get_invoice` match looking bills up. Kofi's late payers point to `send_invoice_reminder`, and the mistaken bill points to `cancel_sent_invoice`. The seventh, `generate_invoice_qr_code`, is named for producing a QR code for an invoice.